Refusal handling written for Claude Opus 5.5 needs three reviews before it serves Claude Fable 5.2. First, cover all refusal categories rather than only the familiar ones; the value arrives in `stop_details.category`. Second, plan for lost reasoning: once a router or fallback hands the conversation from Claude Fable 5.2 to Claude Opus 5.5, the thinking blocks that Claude Fable 5.2 wrote are absent from subsequent turns. Third, check any hand-written list of retry models, because only targets permitted for Claude Fable 5.2 belong in an explicit list in the beta `fallbacks` parameter.